**Claude Fable 5.2 rate limit**

Claude Fable 5.2 has its own rate limit on Claude Platform. It is separate from the limit that Claude Fable 5.1 and Claude Fable 5 share with each other. Check your rate limits before you move production traffic, and don't treat the limit that applied to the older models as the one for the new ID. The model name change from Claude Fable 5.1, in Python, looks like this:

```python
model = "claude-fable-5-1"  # Before
model = "claude-fable-5-2"  # After
```